A museum's digital archivist, Sofia, built a question-answering prototype over a dozen exhibition catalogues. Now the curators want it to cover the whole archive, which runs to a great many documents, and she needs a design that stays efficient at that size.

Her prototype is a RAG pipeline. RAG stands for retrieval-augmented generation, in which relevant material is retrieved and given to a language model as context. For the larger archive, the Claude Cookbooks repository from Anthropic (anthropics/claude-cookbooks) has a notebook called `Multi_Document_Agents.ipynb`. It helps developers build an efficient RAG pipeline for a large number of documents. Sofia will find it in the `third_party/LlamaIndex` folder, which collects cookbooks for building LLM applications using Anthropic and LlamaIndex, a data framework for LLM-based applications that benefit from context augmentation. The same folder has `Basic_RAG_With_LlamaIndex.ipynb` for building RAG pipelines in general.